Mei, a freelance web developer, has three unrelated chores on Monday morning: a dependency update, a broken footer, and a missing test. Her habit is to open three terminal tabs with Claude Code and click between them to see which one is waiting.

Agent view replaces the tab-hopping. It is a single screen in Claude Code for dispatching and monitoring sessions that run in the background, and it is a research preview. She opens it with:

```bash
claude agents
```

From there Mei hands off each chore as its own session, checks status at a glance, and steps in only when a session needs her. The approach suits independent tasks like these. Sessions dispatched from agent view report their results only to her, and she remains the person who hands out the work and checks back later.